**Totaling usage for one cost code**

At a consulting firm, Felix labels claude.ai Projects with a cost code and maintains a side list mapping Projects to codes. The `tags` query parameter on the Claude API's beta endpoint `GET /v1/organizations/analytics/usage` filters by tag value directly:

```
GET /v1/organizations/analytics/usage?starting_at=2026-03-01T00:00:00Z&tags[claude_project][cost_code][]=CC4410
```

This form matches the tags of the Project the usage ran in. The other form, `tags[claude_apps][cost_code][]=CC4410`, matches the value that `tags.claude_apps[cost_code]` shows in `group_by[]`: the chat or session's value for usage outside a Project, otherwise the Project's value. The request gets a 400 with a parent organization's API key, or where the organization can't use these tags. Keys and values are part of the URL, so they can appear in request logs. The endpoint requires the `read:analytics` scope or an Admin API key and rejects organizations with HIPAA readiness enabled.